**Handling user input of unknown size before it reaches Claude**

When users can submit text of any length, an application on the Claude API cannot predict its input-token cost without measuring each submission. Measuring before sending gives the application a choice about payloads that are too big: cut them down by truncation, condense them into a summary, or send them to the Files API. The measurement comes from the token-counting endpoint, and using it this way, as a checkpoint at intake, is known as an ingestion gate.